In Claude Code, the `/goal` command sets a completion condition that an evaluator model checks when Claude finishes a turn. That check has an exception for background work. If a subagent or a background shell command is still running at the moment a turn ends, Claude Code performs no evaluation for that turn. The condition is next judged at the end of the first later turn that finishes while nothing is running in the background.